Moving an Xsolla headless shop out of sandbox so that it takes live payments involves several steps: a licensing agreement, a tax interview, switching sandbox flags and token mode, and deployment of webhooks and a public HTTPS storefront. In the Xsolla AI Toolkit plugin listed in the Claude marketplace, these go-live steps belong to the skill called production.